Each Monday, a sales operations lead named Adaeze opens her team's Looker dashboard, finds the same metric, and types the numbers into a file so that she can draft the weekly update. Finance's Tableau view gets the same treatment at month end.

Internal dashboards like these are a fit for Claude in Chrome, the feature that lets Claude read and act on pages in the browser. Whether it is a Tableau view, a Looker dashboard or another BI tool, Claude can pull the numbers, download them to her computer, and use them as context for tasks in Claude Cowork. Adaeze logs in to the dashboard once in Chrome, because Claude can't sign in for her. She then asks in Cowork for Claude to get Monday's figures from the dashboard and draft the update from them.